**Someone set up plugins and channel managers for one of our Claude Tag channels, but I see no trace of them in API responses. Does that mean a delete leaves them alone?**

Being invisible to the API doesn't protect them. The Claude Tag API doesn't show some of a channel's configuration, including its own lists of plugins, skills, and channel managers, yet channel removal deletes that configuration too. The deletion can't be undone.

To see what you'd lose, open the channel in claude.ai and review it before you send the delete request. A review based only on API responses would miss those lists. This applies to the Claude Tag API beta, which is available to Claude Enterprise organizations only.